**Q: How far can I trust the run times quoted in the binder-gauntlet step catalogue?**

Read them as orders of magnitude. The timings in binder-gauntlet's `steps.md`, in Anthropic's life-sciences repository, describe a first run: about thirty designs picked from a few hundred candidates, each 50–120 residues long, against a single target domain. The assumed hardware is one data-centre GPU with 40 GB of memory or more.

Actual times vary with the tool, its build, the GPU and the lengths involved. For that reason the catalogue tells you to time your own first small batch and plan the campaign from that measurement instead of from its printed figures.